For cross-platform compatibility when Web, Linux and Windows participants trade custom commands, the advice in the Zoom plugin of Anthropic's knowledge-work-plugins repository is to format messages as JSON strings. The underlying types are not the same: wide `const wchar_t*` on Windows, UTF-8 `const char*` on Linux and an ordinary JavaScript string in the Web SDK. These are the string types of the Zoom Video SDK command channel, which exchanges custom data between participants in one session.